**Q: Three small annoyances in Claude Code: waiting for Claude to finish before running `/doctor`, hunting for vim mode in `/config`, and jumpy fullscreen scrolling in Cursor. Any fixes?**

Claude Code 2.1.116 (April 20, 2026) touched all three.

- **`/doctor`**: it became possible to open it while Claude is responding, without waiting for the current turn to finish.
- **`/config`**: search began matching option values, so searching "vim" finds the Editor mode setting.
- **Scrolling**: `/terminal-setup` began configuring the editor's scroll sensitivity, which gave smoother fullscreen scrolling in VS Code, Cursor and Windsurf terminals.

For the scrolling problem in Cursor, `/terminal-setup` is the command to run.